**Making a Go session container stop on interrupt or SIGTERM**

For a Go program that acts as the entrypoint of a per-session Claude Managed Agents (beta) self-hosted sandbox, cancellation travels through the context. Bind `os.Interrupt` and `syscall.SIGTERM` to a context so that either signal cancels it. Next build the worker with `/workspace` as its working directory and process the claimed work item by passing that context to `HandleItem`, along with a zero `environments.HandleItemOptions{}`.

```go
ctx, cancel := signal.NotifyContext(ctx, os.Interrupt, syscall.SIGTERM)
defer cancel()

// client: the Anthropic Go SDK client
worker := environments.NewEnvironmentWorker(client, environments.EnvironmentWorkerOptions{Workdir: "/workspace"})
worker.HandleItem(ctx, environments.HandleItemOptions{})
```